Keeping the environment key away from an agent matters when sessions in one self-hosted environment do not all trust each other, because the key can claim any session's work. The `cloudflare-containers/` demo in claude-quickstarts exposes that key to the agent, so it does not fit that case. Sibling demos offer two other approaches. A per-session token for each sandbox is what `modal/`, `daytona/`, `vercel/` and `docker-memory/` provide, while holding the key outside anything the agent can read is the approach of `cloudflare-worker/`.